A principal at a buyout fund has several target companies under review, each with hundreds of files in different formats. His partners want the numbers in a common layout, a few downside cases, and a ranking against the fund's checklist.

For this, Anthropic offers the private equity plugin for Cowork, which it says is built for deal sourcing and diligence. With it, according to Anthropic, Claude can review large document sets, extract standardized financial data, model scenarios and score opportunities against investment criteria. The files are the document sets, the common layout is the standardized data, the downside cases are scenarios, and the checklist supplies the criteria. The plugin is one of five Anthropic-developed finance plugins in the public finance plugin repository, where his team can install it directly or adapt it to the fund's own workflows and terminology.